A marketplace tags thousands of secondhand listings with Claude Haiku 5.5. The developer copies a list of backup models from a sibling service into these requests, and every call starts failing with a 400 error.

The cause is that Claude Haiku 5.5 has no permitted fallback models. It has no server-side fallback, in which the Claude API retries a declined request on another model, and it has no fallback credit. A `fallbacks` list therefore returns a 400 error. Switching to `fallbacks: "default"` doesn't bring a second attempt either, because a declined request simply stays declined.

The fix is to drop the list and write the retry in the tagging service. A retry with no credit token can go to any model. The developer should budget for it, since a retry after a Claude Haiku 5.5 refusal pays the full price of writing the fallback model's cache.